While reviewing a product catalog, a data steward at a manufacturer spots a field labeled as a part number that actually holds supplier codes. He wants to take the wrong label off and put the right one on, working through an AI assistant.

Labels of this kind, which say what category of data something holds, are data classifications. Collibra's MCP server manages data classifications, according to its plugin listing in the Claude marketplace. The server connects AI assistants to an organization's enterprise data intelligence platform, and its tools include a pair for this work: `add_data_classification_match` and `remove_data_classification_match`. The steward's correction has two parts, a removal and an addition, and the two tool names line up with them. Data stewards are one of the three groups, along with analysts and engineers, that the listing says the server is built for.